**Teaching a financial analysis skill a new industry**

To make its Financial Analyzer custom skill for Claude cover another industry, the Claude Cookbook notebook supplies thresholds for five ratios. Liquidity (`current_ratio`), leverage (`debt_to_equity`), profitability (`roe`) and `gross_margin` use the scale excellent, good, acceptable, poor. Valuation (`pe_ratio`) uses undervalued, fair, growth, expensive. Two of the five lines look like this:

```python
'roe': {'excellent': 0.22, 'good': 0.16, 'acceptable': 0.11, 'poor': 0.07},
'pe_ratio': {'undervalued': 18, 'fair': 28, 'growth': 40, 'expensive': 55}
```

These thresholds sit under a new `'healthcare'` key in the `BENCHMARKS` dictionary of the skill's Python script `interpret_ratios.py`.